**When does `manifest_error` get filled in? On my last marketplace validation it was `null` even though the result was invalid.**

It's reserved for cases where nothing could be validated. In a validation report from the Plugins API for Claude Enterprise, `manifest_error` and `manifest_error_code` are set when the repository or archive couldn't be read, or when `marketplace.json` is missing, malformed, or over a limit. Your report had `null` there, so the content was read, and the failure comes from plugins listed in `plugin_errors` that a synchronization would skip.

`total_plugin_count` is a useful companion field. It gives the number of plugins that `marketplace.json` declares, and it is `0` when that file couldn't be read. Check `manifest_error_code` before concluding from a zero that the marketplace is empty.